**inventory-planner: slow-mover categories**

inventory-planner, a skill in Anthropic's Small Business plugin, keeps zero-velocity and very slow items on a separate list, and they are never reorder candidates. It uses three categories:

- **Zero velocity:** no units sold in 28 days, reported with the cash tied up.
- **Overstock:** more than 120 days of cover, reported as excess units and dollars.
- **Dead stock:** no movement in 90 days, with clearing, bundling, or discounting suggested.

The skill totals the cash sitting in these items and calls that figure usually the most surprising number in the report and often the most useful.